**Our product ships on several clouds, and I'd love one model choice that works with async tools on all of them. Does such a model exist?**

Six do. Claude Opus 5.5, Claude Opus 5, Claude Opus 4.8, Claude Sonnet 5.5, Claude Sonnet 5, and Claude Haiku 5.5 support async tools on the Messages API on every platform that offers the feature. Async tools let your application mark a slow call as running so Claude can carry on.

Those platforms are the Claude API, both Claude Models on Google Cloud offerings, Microsoft Foundry (hosted on Anthropic or on Azure), Amazon Bedrock, Amazon Bedrock (bedrock-runtime), and Claude Platform on AWS. One of them carries conditions: on bedrock-runtime, support is through InvokeModel only, not Converse, and it isn't available in AWS GovCloud.